An advisor getting ready for a client meeting, who asks for an agenda, talking points or what has changed since the last meeting, wants the prep doc that the `/pre-meeting` skill builds in Claude for Financial Advisors. If such a request arrives during a portfolio review, Claude is instructed to answer the portfolio question there, leave agendas and talking points out, and offer `/pre-meeting`. That handoff is written into Anthropic's `portfolio-rebalance-review` skill.